To cut costs, the maintainer of a museum audio-guide chatbot wants to turn on prompt caching for conversations that are already underway. Doing so means adding cache markers to content sent several turns ago, and she has been told never to touch earlier content when Claude's reasoning is being passed back.

That advice comes from the prefix check, which models with preserved thinking, including Claude Opus 5.6 and Claude Haiku 5.5, run on the Claude API and some cloud platforms. It fails when `system`, `tools`, or an earlier message differs from what preceded a thinking block when Claude wrote it. `cache_control` markers are exempt. They tell the API where to cache, and Claude doesn't read them as content, so they never count as a change. She can add the markers to live conversations, provided the text that they're attached to stays the same.